**Credential lookup in the Anthropic Terraform provider**

The Anthropic Terraform provider checks six places for a credential and stops at the first one that it finds:

1. `profile`, `api_key`, or `auth_token` in the provider block
2. The `ANTHROPIC_API_KEY` environment variable
3. The `ANTHROPIC_AUTH_TOKEN` environment variable
4. The profile that `ANTHROPIC_PROFILE` names
5. The federation environment variables
6. The active profile

Arguments written in the provider block therefore outrank every environment variable, and the active profile is used only when the other five places hold nothing.